**Defining agent tools without writing JSON Schema**

Writing JSON Schema by hand is part of declaring tools on the raw Messages API. A Python developer who would rather express a tool with ordinary Python types can skip that step by building on the Claude Agent SDK. There, the combination of Python types and a decorator takes the place of the hand-written schema. The decorator is named `@tool`.